**I have a group's member list from the Compliance API and want to link each person to their activity, chats and sessions. Do I need an ID mapping table?**

No mapping is needed. The `user_id` on a record from `GET /v1/compliance/groups/{group_id}/members` is the same `user_...` identifier that the Activity Feed, the chat list and the remote session list accept. It also matches `user.id` on local session objects and on remote session objects owned by a user.

Agent-owned remote sessions need different handling. On those, the human's ID is in `started_by_user.id`, and only when one was recorded. A join that checks `user.id` alone won't connect those sessions to a person, so compare against `started_by_user.id` for them.